**`claude-opus-5`, `claude-fable-5-1` and `claude-mythos-5-1` in the Anthropic Java SDK**

These three model identifiers entered the Anthropic Java SDK in two releases. The `claude-opus-5` model was added in version 2.52.0, dated 2026-07-24. Support for `claude-fable-5-1` and `claude-mythos-5-1` followed together in version 2.60.0, dated 2026-09-01, a little over five weeks later.